List Deployment Runs on the Claude API, the beta Managed Agents endpoint that returns the records of scheduled and manual deployment runs, takes the Anthropic API key as a bearer token in the `Authorization` header. In curl the key is read from the `ANTHROPIC_API_KEY` environment variable and sent alongside the version and beta headers:

```bash
curl https://api.anthropic.com/v1/deployment_runs \
    -H 'anthropic-version: 2026-10-21' \
    -H 'anthropic-beta: managed-agents-2026-04-01' \
    -H "Authorization: Bearer $ANTHROPIC_API_KEY"
```

This form applies to `api.anthropic.com`. Claude Platform on AWS and Google Cloud (Anthropic managed) use their own cloud credentials for the same endpoint.